**NuGet shows old 3.x releases of `Anthropic`. Which version is Anthropic's own?**

*Pinning dependencies for a new C# service. The version history of the `Anthropic` package goes back to 3.X and lower. Can I pick any of them and still get the official SDK?*

No, pin version 10 or later. From 10 onward, the NuGet package `Anthropic` is the official Anthropic SDK for C#. Versions 3.X and below share the name but contain a different library, the community-built tryAGI client, which has since moved to the `tryAGI.Anthropic` package. To add the official SDK to your project, run:

```bash
dotnet add package Anthropic
```

Afterward, check that the version your project references is 10 or higher.